**I work in sales and can't write a line of code. Aren't custom Claude Skills really a thing for developers?**

You don't have to be technical to create one. Start by identifying a well-suited task, such as the way you prepare for sales calls, and describe it to Claude for Claude to turn into a skill. Claude builds it and structures it into a properly formatted skill file. The result is a package of your approach that Claude applies when the task comes up again.

People who prefer to can also write their own custom skills. Either way, Skills are available on Free, Pro, Max, Ultra, Team and Enterprise plans, with Code execution and file creation turned on.